Every Monday, Kenji opens Claude Code and types nearly the same request about his online shop's repository. He has started to wonder where he could learn to stop doing recurring chores by hand.

Claude Academy addresses this theme in its "Claude Code in action" course, in the section named "Automate repeat work". Two lessons make up that section. The first is "Scheduled tasks and headless", and the second is "GitHub Actions and Code Review".

Going by the titles, Kenji's weekly chore points to "Scheduled tasks and headless", so that is the lesson for him to open first. Because his shop's code lives on GitHub, he can continue with "GitHub Actions and Code Review", which completes the section. In the course outline, "Automate repeat work" sits after "Configure Claude" and before "Verify and share".